**How do I stop a Managed Agents session that's in the middle of working? Is there a cancel call in the TypeScript SDK?**

You stop the work by sending an event. In Claude Managed Agents, an interrupt is an ordinary client event of type `user.interrupt`, and it goes through the beta `events.send()` method like any other event:

```ts
await client.beta.sessions.events.send(session.id, {
  events: [{ type: 'user.interrupt' }],
})
```

The first argument is the ID of the running session, and the `events` array holds one object whose only field is `type`. Other SDK languages follow the same shape. The session does not halt at the moment of the call: it continues to a safe boundary and then goes idle, so keep reading the event stream afterward.